# How to remove a service account from a workspace with curl

These steps use Remove Workspace From Service Account, an endpoint in the beta organization API of the Claude API.

**1. Get an OAuth access token with the `org:admin` scope.** Run the following command, or obtain the token through a workload identity federation rule. An Admin API key is not accepted by this endpoint.

```bash
ant auth login --scope org:admin
```

**2. Collect the two IDs.** Both are string path parameters. `service_account_id` is the ID of the service account, and `workspace_id` is the ID of the workspace that it should leave.

**3. Choose the optional headers.** `anthropic-version` takes a string, and `anthropic-beta` takes an array of AnthropicBeta values. Neither is required. The request below sends only the version header.

**4. Send the DELETE request.** The variable is named `ANTHROPIC_API_KEY`, but the value that it holds must be the `org:admin` OAuth access token from step 1.

```bash
curl https://api.anthropic.com/v1/organizations/service_accounts/$SERVICE_ACCOUNT_ID/workspaces/$WORKSPACE_ID \
    -X DELETE \
    -H 'anthropic-version: 2026-10-21' \
    -H "Authorization: Bearer $ANTHROPIC_API_KEY"
```

**5. Read the response.** A 200 response has three fields:

```json
{
  "service_account_id": "service_account_id",
  "type": "service_account_workspace_member_deleted",
  "workspace_id": "workspace_id"
}
```

`type` is `service_account_workspace_member_deleted`. In a real response, `service_account_id` is the tagged `svac_...` ID and `workspace_id` is the tagged `wrkspc_...` ID, each as named in the request. Because the two IDs repeat what was sent, they don't prove that a membership ended. A DELETE against the implicit default-workspace membership, for instance, returns 200 and changes nothing.